**Pins on a plugin marketplace entry in Claude Desktop on 3P**

A pin, such as a `ref` that fixes a git marketplace at one commit, is the first thing to check when plugins from a Claude Desktop on 3P marketplace don't install or update automatically. A plugin marketplace is a `marketplace.json` catalog of Claude plugins, added through an entry in `allowedPluginMarketplaces`. If the entry needs a pin, the pin must be valid. Three mistakes can make the entry behave as `"available"`: a shortened commit SHA, `manifestSha256` set on a git source, and `ref` set on a `url` source.